`quickdesign video upscale` is the QuickDesign CLI (`@quickdesign/cli`) command that kicks off a video upscale. It takes the video as a URL and uses either Topaz or ByteDance as the provider:

```
quickdesign video upscale --video <url> --provider <topaz|bytedance> [--factor] [--wait] [-o path]
```

Upscale jobs have their own tracking commands in the `video` group. `upscale-status <jobId>` checks once, `upscale-wait <jobId> [--timeout] [-o path]` resumes polling, and `upscale-history [--limit]` lists upscale jobs.